**Q: Zoom's text editor sample syncs with Y.js, so I figured I could keep its signaling setup when my app goes live. Is that fine?**

Not for production. Zoom's texteditor sample app, at github.com/zoom/zoomapps-texteditor-vuejs, uses public Y.js signaling servers. The Collaborate mode guide in the Zoom plugin for Claude (Anthropic's `knowledge-work-plugins` repository) notes this and says, "For production, host your own signaling server." In the guide's Y.js pattern, the server URL is the `signaling` option of the `WebrtcProvider` from `y-webrtc`, so your own address goes there:

```javascript
const provider = new WebrtcProvider(meetingUUID.meetingUUID, ydoc, {
  signaling: ['wss://your-signaling-server.com']
});
```

Here `meetingUUID` is the result of `await zoomSdk.getMeetingUUID()`, and `ydoc` is the shared `Y.Doc`.